**After my code compacts the conversation, do I send `remaining` in the task budget once, or keep sending it?**

Keep sending it. For task budgets on the Claude API (a beta, advisory token allowance for an agentic loop, header `task-budgets-2026-03-13`), the `remaining` value you compute after client-side compaction belongs on every request from then on, and the compacting request is merely the first. The server has no memory of the budget spent on messages your code removed, and `remaining` falls back to `total` whenever it is omitted. Suppose `total` is 128000 and you removed messages worth 45000 tokens: you pass `128000 - 45000` on each following request. The value stays unchanged until your code replaces the history again.